Before comparing timed and untimed runs, QA engineer Lucas wants proof that a worker spawned late was really shown the team's elapsed time, and his scattered print statements don't settle it. The Python agent loop in the Claude Cookbook recipe "Multi-agent teams under latency pressure and budgets" writes what each agent was shown into the run's log as `[task]`, `[clock]` and `[report]` entries. The log lives on the hub, the object holding one run's shared state, and recording an entry prints nothing:

```python
hub.log.append({"seconds": round(clock.elapsed), "agent": name, "text": text})
```

After the run, Lucas reads the entries back:

```python
clock_entries = [e for e in hub.log if e["text"].startswith("[clock]")]
```

Each entry names the agent and the second it was recorded, so he can check that a helper spawned three minutes in saw something like `[elapsed 182s]` on its first turn, not 0s.